The Zoom plugin's Meeting SDK React Native 5-Minute Preflight Runbook, written for use with Claude, gives an order for choosing the meeting interface. Its wording is: "Choose default/full UI first, then move to custom UI after stable join/start." A React Native app embedding the Zoom Meeting SDK therefore begins on the default, full interface, and a custom interface waits until joining and starting meetings works stably.